# How to make a Claude widget and put it on your Home Screen

Claude for iOS can build a custom widget for an iPhone or iPad from a request in a chat. The feature is in beta on the Pro, Max, and Ultra plans. It is separate from the Claude widget that starts a new chat, dictation, or a photo.

**Requirements.** You need the latest version of the Claude app and iOS 26.4 or iPadOS 26.4 or later. The extra large size needs an iPad, or an iPhone with iOS 27; for an older widget, ask Claude to add the iPad size. Claude makes the best widgets with the newest Opus or Sonnet model.

**Make it.** Type a request such as "Make me a water tracker widget," or start from a template in Settings > Widgets in the Claude app. Widgets can't be made in an incognito chat.

**Place it.**

1. Open the Claude app once so the device gets the widget.
2. Touch and hold the Home Screen, then tap "Edit."
3. Tap "Add Widget."
4. Choose Claude and swipe to Widgets in the size you want.
5. Tap "Add Widget," which opens a sheet.
6. Tap "Choose," then tap your widget.
7. Tap outside the sheet to close it.

A small widget can also show in StandBy, in CarPlay, and on an iPad Lock Screen.

**Adjust it.** Touch and hold the widget. Tapping a size resizes it, and "Edit Widget" lets you show another widget in its place. When the device's text size is above the default, widget text gets larger where it has room. At accessibility text sizes, a large widget shows less content in larger text.